**`~/.claude/settings.json` on a Linux remote machine: proxy and CA variables**

`~/.claude/settings.json` on the Linux remote machine is where you set proxy and CA (certificate authority) variables for Claude Desktop SSH sessions. Edit it if that machine needs a proxy or a CA certificate and the session shows one of these messages:

* `The connection from <host> to the API failed`
* `Claude Code on <host> couldn’t verify the API connection’s certificate`

`<host>` stands for your host's name. Preserve whatever keys the file already holds when you add the variables.